To learn how two studies in Benchling differ, a researcher gives Claude two things at the outset: which studies are involved and what the analysis should reveal. One prompt that does both asks Claude to summarize the study designs for ST042 and ST043, explain how they are different, include a table of key differences, and link all notebook entries and sources. Describing the task this way is the first step of Claude's preclinical study analysis workflow, which needs Claude connected to the research platform.